# How to upload Claude for Microsoft 365 manifests to your tenant

These steps apply when you deploy the Claude add-ins through Amazon Bedrock, Google Cloud Vertex AI, Microsoft Foundry, or an LLM gateway, and the setup wizard has already generated your manifest files.

1. **Check your files.** `manifest.xml` covers Excel, PowerPoint, and Word. Outlook needs `manifest-outlook.xml`, which the wizard adds when you say that you are deploying to Outlook. The two can't be merged, because Microsoft's add-in schema for mail applications is different.
2. **Upload.** In the Microsoft 365 Admin Center, go to Settings, Integrated apps, Upload custom apps. Pick "Office Add-in" as the app type and upload `manifest.xml`. For Outlook, do this again with `manifest-outlook.xml`, which becomes a second custom app.
3. **Assign users.** "Entire organization" fits a configuration that everyone shares. If you wrote per-user attributes, choose "Specific users/groups" and match the configured people exactly, because anyone else would open an unconfigured add-in. On Bedrock direct, this setting does not restrict who can use the AWS role.
4. **Finish.** Accept the permissions and complete the deployment.
5. **Wait and verify.** Allow as long as 72 hours, and ask users to restart the app if the add-in is missing. In Excel, PowerPoint, and Word it is listed under Tools, Add-ins on Mac and Home, Add-ins on Windows. Outlook shows it in the message ribbon of an open email.

Assign a pilot group first and widen the assignment after the pilot confirms that the add-in works. Changing the assignment needs no redeployment. If your enterprise application requires assignment, add the new users to it as well.